**Q: What does the `detect-breaking-changes` job compare my branch with in anthropic-sdk-typescript?**

According to the repository's CLAUDE.md, where CI runs `detect-breaking-changes`, the job checks the generated tests from a base against your branch. The base is the `breaking-change-baseline` tag when the repository has one, and otherwise `main`. With neither a tag nor `main`, the job skips.

Where the repository also keeps a separate branch for the next release, a branch with commits of its own uses the commit where it left that branch instead, so a break that is already there doesn't fail it. If one of the branch's own commits has a `breaking-change-baseline-<name>` tag, that commit is the base.